# Dividing the work of an EFS storage rollout

Setting up an Amazon S3 bucket for customer-owned storage under Enterprise Frontier Safeguards (EFS, in beta) involves two systems, the Claude Console and AWS, and often more than one person. This plan assigns the work.

**The automation owner.** Teams that script their setup or manage many workspaces can register, check and attach the bucket with the Admin API. The setup file is the exception, since it has to be fetched in the Claude Console.

**The Organization Admin.** For a bucket registered through the API, this person goes to the Data retention page, chooses **Organization** at the top, clicks **Finish setup** next to the bucket, and halts at **Create in AWS**. The file and commands there have the organization's values filled in.

**The AWS operator.** Fetching the file and running it can be separate jobs. In the Console's **Connect storage** flow, the admin sends the file and commands to whoever works in AWS, waits until they're done, and then clicks **Test setup**. The operator's evidence of completion depends on the tool. CloudFormation prints `Successfully created/updated stack` with the stack's name. Terraform finishes with `Apply complete!` and outputs that include the bucket's name, region and key ARN. The operator may also build the resources by other means, as long as they match the file.

**The owner of any older setup.** Someone should know whether the organization has a setup whose roles carry fixed names like `anthropic-efs-ingest` and that passed **Test setup**. That setup and its storage destination are left alone. A file that creates seven roles must never be applied in its Terraform folder, because the apply deletes the fixed-name roles and Anthropic loses access.